The eval-audit-and-sweep skill tells Claude to launch a sweep from the main session as a background process, because delegating it to a subagent that then exits tends to get the process tree reaped mid-run. It also says to run every cell (model and parameter combination) of every trial concurrently, since most harnesses already retry on 429s. One caveat applies: cells run under different concurrency loads do not have comparable wall-clock latency. Tokens and cost are unaffected, but the TTLT (time to last token) plot is only indicative unless every cell ran under the same load.